"It's only a meeting summary, so I didn't bother with details," says Annika, a project assistant. She saves careful prompting for big tasks and sends Claude bare requests for small ones, then finds that Monday's summary is a table and Tuesday's is an essay.

Output quality guidelines are meant for small jobs too. These are short lists of qualities the response should have, such as length, format, required elements and tone, and they belong in almost every prompt written for Claude. They work as a safety net for getting consistent, useful results.

For Annika, three lines are enough:

```
Summarize these meeting notes.

Guidelines:
1. Use at most five bullet points
2. Name the owner of each action item
3. Keep the tone neutral
```

Process steps, the other way of being specific, are what she adds when a problem is complex.